**I assumed the playground skill in claude-plugins-official leaves the look of the page up to Claude. Does it say nothing about styling or clutter?**

It does set rules for both. Anthropic's playground skill specifies a dark theme with minimal chrome for every playground, the single-file HTML explorer it has Claude build. The UI uses a system font, while code and values appear in monospace. On clutter, the skill treats showing too many controls at once as a common mistake. Its remedy is to group the controls by concern and to hide the advanced ones in a collapsible section, so that fewer controls are on display together.